**There's so much a company could hand to agents. How did Canto figure out what to build first, and who built it?**

Canto ran a thought exercise, which CEO Wain Kellum described in Anthropic's customer story on the company's work with Claude. The team assumed it had bought only the customers and the annual recurring revenue (ARR) they generate, nothing else. It then asked what it would build if the business had been designed for an agentic operating platform from day one. Kellum said this produced a long list of things to build and showed skill gaps that Canto had to close. Some agents have been built by individuals and some at the functional level, while the AI Ops team has gone deep on the biggest bets.